**New to MCP here. What is a "task" supposed to be? Just another kind of tool call?**

No. In SEP-1686, the Model Context Protocol proposal created 2025-10-20, a task wraps a request, such as a tool call, and tracks it. The proposal defines tasks as durable state machines holding information about how the wrapped request is executing. They serve two purposes: the requestor (the side that sent the request) can poll to see where execution stands, and it can fetch the result later, a pattern the proposal calls call-now, fetch-later. Keep in mind that SEP-1686 records the experimental tasks feature of the `2025-11-25` specification, and the draft specification moves tasks into the `io.modelcontextprotocol/tasks` extension.